Two weeks are blocked out on the calendar of a wine-pairing app's only backend developer, who expects to rebuild every call to Claude when leaving Amazon Bedrock. The app currently posts to `bedrock-mantle.{region}.api.aws` at `/anthropic/v1/messages`.

That address identifies the integration as Claude in Amazon Bedrock (`bedrock-mantle`), which already takes Messages API request bodies and already streams server-sent events (SSE). Claude Platform on AWS, the Anthropic-operated offering reached through an AWS account, uses both, so the bodies and stream format carry over. Four things in the request change:

- The base URL becomes `aws-external-anthropic.{region}.api.aws`.
- The SigV4 signing service name goes from `bedrock-mantle` to `aws-external-anthropic`.
- Model IDs change, for example `anthropic.claude-haiku-4-5` to `claude-haiku-4-5`.
- The `anthropic-workspace-id` header is added, and inference and resource requests require it.

This short list applies to `bedrock-mantle` only. InvokeModel or Converse callers must also rewrite their request and response shapes.